A developer who wants to give Claude a system-level instruction after a conversation has started can do so on Claude Haiku 5.5, Sonnet 5.5, Sonnet 5.6, Opus 4.8, Opus 5, Opus 5.5, Opus 5.6, Fable 5, Fable 5.1, Fable 5.2, Mythos 5, Mythos 5.1 or Mythos 5.2, but not on Claude Sonnet 5. The feature for this is the mid-conversation system message. Its status is GA rather than beta on the Claude API, Claude Platform on AWS, Vertex AI, Microsoft Foundry and Amazon Bedrock, although Bedrock's Converse API rejects it entirely and InvokeModel has a shorter model list.